**The second egress policy change for a running MCP tunnel stack (Helm)**

The second egress policy change is the edit that removes the pods' direct route to Anthropic on a running Claude Enterprise MCP tunnel stack. It applies to Helm installs where the network's HTTP forward proxy was added under `mcpServers` in the chart's egress policy, the outbound rules set under `networkPolicy.egress` in `values.yaml`. For such an install, the `mcpServers` entry was only the first of two changes, and the egress policy is unfinished until the second one is made.